With nothing stored but a session ID, an application can still read back where a Claude Managed Agents (beta) session stands. A dashboard might display `status` and `usage` for a run started earlier, and both fields come from the session's details. The TypeScript SDK call that returns those details is `client.beta.sessions.retrieve`.

```typescript
async function describeSession(sessionId: string) {
  const details = await client.beta.sessions.retrieve(sessionId);
  return { status: details.status, usage: details.usage };
}

await describeSession("sesn_011CZxAbc123Def456");
```